# What happens to sessions when the SSH allowlist changes in Claude Desktop

In Claude Desktop, an SSH remote session is a Code session that runs on another machine, and the `sshHostAllowlist` key names the hosts that users may connect to. Editing that list can affect work in progress, so administrators plan for users' sessions first.

**Removing a host.** As soon as a device applies a list that no longer covers a host, Claude Desktop refuses new sessions and new connections there. Within minutes it goes further: sessions and terminals running on that host end, and messages not yet sent are discarded. Putting the host back on the list restores none of this. An empty list, `[]`, has that effect on every host. Claude Desktop ends nothing in cases where it can't be sure of the list, and releases before 19.28495.1 leave an already running session alone.

A device that has no connection to the host when the list arrives is a further exception. Claude Code on the host carries on, just as it does through any dropped connection. Stopping its processes on the host is the way to be certain that the work is over.

**Replacing an entry.** Where a bootstrap server or the Enterprise Admin Console delivers the allowlist, a replacement is made in two steps: the new entry goes in first, and the old one comes out after Claude Desktop has restarted on users' devices.

Claude Desktop 20.24353.0 or later also accepts the swap as a single change, and an open app applies it with no restart. The swap must not be combined with another change that needs a restart. If it is, the app drops the old entry immediately and picks up the new entry only at that restart.